The "Guest Lecture: Leadership in Engineering" series includes a one-hour session dated October 13, 2026, 10:00–11:00 AM PT. Although the webinar appears on claude.com, what its speakers say represents their own views rather than those of Anthropic. Its subject is acting as the Directly Responsible Individual (DRI) for one's career, and its title is "DRI-ing Your Career."